Pages 3-5 of an S&P Global earnings preview hold Figures 1-8, numbered sequentially; the Consensus Estimates table on page 2 is left out of the numbering. Under each chart and table goes the attribution "Source: S&P Capital IQ". Gains read in green (#0d7a3e), losses in red (#c0392b) and flat values in gray (#555), through the CSS classes `pos`, `neg` and `neutral`, and the previewed company's table row stands out on a light blue background through `highlight-row`. All of this is laid down in the earnings-preview-beta skill's report template.